`/bundles/{bundle_id}/targets` manages where a Claude Tag bundle applies. `GET` lists the channels and workspaces that the bundle is attached to, and `POST` attaches it to a channel or workspace. `DELETE /bundles/{bundle_id}/targets/{id}` detaches it, where `id` is the one that attaching the bundle returned. The paths follow `https://api.anthropic.com/v1/organizations/claude_tag` in the Claude Tag API, which is in beta and available to organizations on a Claude Enterprise plan.